**Blocked sensitivity labels and Microsoft 365 connector search**

Sensitivity label blocking lets an organization on a Claude Enterprise plan block some Microsoft Purview sensitivity labels in Claude. If you connect with a work or school account and a document carries a blocked label, that document can be left out of the Microsoft 365 connector's search results. The connector also refuses a file with a blocked label, or one whose label can't be determined, even when you're able to open it in Microsoft 365.